In the launch script of a museum audio-guide writer, one line copies a secret that no longer exists:

```bash
export ANTHROPIC_AUTH_TOKEN="$OLD_TOKEN"
```

`OLD_TOKEN` was deleted months ago, so the line now exports an empty value. The developer considers that harmless, since the tool is meant to reach the Claude API through Workload Identity Federation, where the Anthropic SDK exchanges an identity provider's JWT for a short-lived token.

An empty value is not a dependable off switch. The SDK works through a fixed precedence chain of credential sources, and a variable set to an empty string can still occupy its slot there. `ANTHROPIC_AUTH_TOKEN` shares second place with `ANTHROPIC_API_KEY`, ahead of profiles and the federation variables.

The developer should delete the export line, or clear the variable before launch:

```bash
unset ANTHROPIC_AUTH_TOKEN
```

Any other unused Anthropic credential variable should likewise be unset, not blanked.